**Q: Our agent loop exits and cleans up as soon as Claude's stop reason is `end_turn`. We're adding async tools next sprint. Anything to change?**

Yes, that exit condition is no longer sufficient. With async tools in the Claude Messages API, you can answer a tool call with `status: "running"` to indicate that it hasn't finished. Claude is then able to end its turn, returning `stop_reason: "end_turn"`, while that call is still in progress.

A loop that quits on `end_turn` alone would leave the result undelivered. Before treating the work as done, check whether any call that you answered with `status: "running"` is still outstanding. If one is, send that call's result when it's ready.